Asked to run a twenty-minute Claude session at the weekly team meeting, a customer support supervisor plans to demo as many features as fit. She has no order in mind and no ending.

Anthropic's curriculum model for Claude training gives her a sequence:

1. Teach the signature move first, the gateway behavior for that product (iterating in Chat, clarifying the goal in Claude Code and Claude Cowork).
2. Advance along the Description spectrum, the options for shaping Claude's output, from one response to every response.
3. Revisit Discernment, the evaluation of what Claude returns, at every step.

The model applies to a quick team session as much as to a formal module. Each should reinforce the product's signature move, introduce features relevant to the learners and close with a Discernment check. That final "now question it" step keeps critical evaluation in the loop.